**Some of our policy lines are subjective, like "no one who looks under 25", and a few may not be checkable at all. My understanding is that the cookbook's compiler still accounts for both kinds. Is that so?**

That's right. The compiler in Anthropic's "Content policy enforcement with Claude" cookbook, the stage where Claude turns policy clauses into rules, treats the two kinds separately. A clause that needs judgment, and "no one who looks under 25" is the cookbook's own example, becomes a judged field. That field gets answered during extraction, the step in which each submission is read into typed fields. A clause that can't be checked at all is listed as uncompilable instead of being quietly dropped.